**Once a patient is enrolled and their case report form is filled out, do we still need a note in their medical record? I'm guessing yes.**

Your guess matches the NIH/FDA clinical trial protocol template in Anthropic's anthropics/healthcare repository. It says it is not acceptable for the case report form (CRF) to be the only record of a participant's inclusion in the study, and that study participation should be captured in the participant's medical record. The reason given is to ensure that anyone who accesses the medical record has adequate knowledge that the patient is taking part in a clinical trial. The template does allow CRFs to serve as source documents, but participation should still appear in the medical record.